# Troubleshooting: /ship Reviewed the Change but Committed Nothing

**Applies to:** Claude Code's `/ship` command on GitLab, Bitbucket, or Azure DevOps. `/ship` normally opens a merge request or pull request, reviews it, and starts a watch, meaning Claude's continued work on the request. `/steward` starts a watch on an open request.

**Symptom:** `/ship` goes on to the review, no commit is made, and no `/ship didn't commit or push` message appears.

**Resolution:** Push the branch yourself. If your remote uses an SSH host alias, fix that before pushing, as described below.

**Possible causes include:**

- *Older version.* Claude Code is earlier than v2.1.348.
- *Self-hosted server.* Claude Code can't use the server's web API, or you chose **No** or **Not now** when asked about your server. On a self-hosted GitLab or Bitbucket server, `gh can't read a pull request from this checkout` and `Claude can't see checks or comments on` can be signs of the web API problem. Setting up the server from a terminal is the fix for those messages.
- *SSH host alias.* The address of a gitlab.com, bitbucket.org, or Azure DevOps remote uses an alias. Move the remote to its `https` address first; on GitLab that address ends in `.git`:

```
git remote set-url origin https://gitlab.com/acme/api.git
```

- *New branch.* The branch is new, and the clone has more than one remote or your network settings block the host.
- *Project hook.* You work in VS Code or the Desktop app, the branch already exists on the remote, and the project has a hook on shell commands. Until you change that hook, `/steward` is blocked as well.
- *Limited watch.* The session has a limited watch, as sessions that use a Claude API key or Amazon Bedrock do.